ext-apps and ext-auth are the existing official Model Context Protocol (MCP) extensions that SEP-2133 (created 2025-01-21) names as consistent with its design. Both already used the patterns that the proposal specifies in two areas: capability negotiation, in which clients and servers advertise the extensions they support, and extension identifiers, which take the form `{vendor-prefix}/{extension-name}`. SEP-2133 is a Final proposal preserved as a historical record, so current requirements are found in the MCP specification and its changelog.